In RLHF (reinforcement learning from human feedback), a technique used to train Claude, the human feedback takes the form of rankings. People are given a set of two or more example texts and rank them. The reinforcement learning process then encourages the language model to prefer outputs that resemble the texts ranked higher in the set.